**Organization webhook endpoint fields**

An organization webhook endpoint (Claude API, beta header `webhooks-2026-10-07`) is a URL where Anthropic sends events about your organization. Anthropic sets its `id`, which starts with `wep_`, plus `created_at` and `updated_at`. `enabled_events` is an array of event type strings, and a create request must list at least one. `name` and `description` are optional. `state` is `enabled` or `disabled`, and `disabled_reason` says why Anthropic disabled the endpoint, or is empty otherwise.

```json
{
  "id": "wep_011CZkZDf8HnUq2mTxRbVn4s",
  "url": "https://example.com/anthropic-webhooks",
  "name": "Storage alerts",
  "description": "",
  "enabled_events": ["external_storage.failed"],
  "state": "enabled",
  "disabled_reason": "",
  "created_at": "2026-10-20T19:00:00Z",
  "updated_at": "2026-10-20T19:00:00Z"
}
```